Thinking about the entire mission differs from thinking only about what just happened and what is immediately about to happen. Nate Schmidt of Cursor called the first "global reasoning" and the second "local reasoning" when explaining two runs of his simulated moon-landing test, as Anthropic reported in July 2026. He attributed the local kind to Claude Opus and the global kind to Claude Fable 5.